# Lecture notes: location and verification of a customer-owned Cloud Storage bucket

**1. The feature.** Enterprise Frontier Safeguards, in beta on Claude Platform, can keep a workspace's Sealed Safety Data in a Google Cloud Storage bucket inside your own project. Anthropic tracks that bucket with a record named External Storage.

**2. Where the bucket may live.** The permitted locations appear in the Claude Console, in the **Connect storage** dialog, under **Google Cloud region**. Any entry there is usable. The recommended one is `us-east5`, since Anthropic's reads and writes to the bucket come from `us-east5`. Picking something else can change what you pay for network transfer.

**3. What the location governs.** It fixes where your cloud provider keeps the bucket's objects. Model inference runs where it otherwise would, and the place where Anthropic processes your data is also unchanged.

**4. Asking for verification.** After the bucket is built, the activate request asks Anthropic to check it. There is no body, so the Python SDK call takes just the record's ID:

```python
client = anthropic.Anthropic()

storage = client.beta.organization.external_storage.activate(
    "estrg_01SDCCSbTxrXDpWc1phhtcfK"
)

print(f"status: {storage.status.type}")
```

A setup that passes all checks prints `status: available`. Clicking **Test setup** in the Claude Console issues the identical request.

**5. How a refused location shows up.** When Anthropic rejects the bucket's region, activation returns a 400 that lacks `error.details.error_code`. A rejected project number or bucket name looks the same, so read the `message` to learn the remedy.

**6. A look-alike to keep separate.** A 503 can also arrive without `error.details.error_code`, from activation or from the request that attaches the bucket to a workspace. It says that Anthropic was unable to run the check. Try again after a few minutes, and involve your Anthropic account team if it keeps happening.